**Telling client programs apart**

The administrator of a university's Model Context Protocol (MCP) server sees traffic from several programs: a lab notebook, a command-line tool and a student project. She had asked developers to tuck their program's name into a custom argument so she could tell them apart.

SEP-2575 ("Make MCP Stateless", created 2025-06-18) already provides a field for it. Every request's `_meta` must include `io.modelcontextprotocol/clientInfo`, which identifies the client software. It uses the `Implementation` schema, which requires `name` and `version` and leaves other fields optional. The lab notebook's minimal value looks like this:

```json
"io.modelcontextprotocol/clientInfo": {
  "name": "lab-notebook",
  "version": "1.4.0"
}
```

Since the field is required on each request, she can read it there and drop the custom argument. SEP-2575 has Final status and does not reflect later changes; the current MCP specification and its changelog are authoritative.